If a secret for the Claude Compliance API gets out, an audit that turns up nothing should not be read as an all-clear. Certain calls are absent from the Activity Feed even when they succeeded, so a key with no `compliance_api_accessed` activity may still have been used. The response to a leaked Compliance Access Key or Admin API key is the same either way: delete it without delay, review the feed for its activity, and replace any downstream credentials within its reach.